The **Compliance API** toggle turns on the Compliance API for Claude Platform on AWS, which an organization needs before it can read Access Transparency events (records of Anthropic personnel accessing its data). The toggle is on the Compliance page at https://platform.claude.com/data-controls/compliance. To reach it, sign in to the Claude Console from the AWS Console with the Admin role. The IAM policy in use must allow `UpdateComplianceSettings`.